A Max subscriber in Japan who receives an invitation meets every condition for Claude Duet, while a user on an Enterprise plan does not, because Enterprise support is planned for later and isn't available yet. The eligible plans are Pro, Max, and Ultra. The eligible countries for the Claude account are Brazil, India, Indonesia, Japan, and the US. A plan and a country aren't enough without an invitation, issued through the waitlist or by an existing user. These rules govern the research preview of Claude Duet, the version of Claude that works in your connected apps when you message it.